An insurance team's Java service turns adjuster notes into claim records with Claude. Car claims and home claims share some fields, and each record is loaded into a single-level table. The developer wants to define the shared fields once without ending up with a sub-object to unpack.

Class inheritance fits here. With structured outputs, the Claude Java SDK derives a JSON schema from a class, and a subclass produces flat JSON in which inherited and own properties sit side by side:

```java
static class Base { public String a; }

static class Derived extends Base {
    public String b;
}
```

Deriving the schema from `Derived` results in output like this:

```json
{
  "a": "hello",
  "b": "world"
}
```

No key wraps the parent's fields. A `CarClaim extends Claim` class would therefore be flat, whereas holding a `Claim` as a field (composition) would create a nested object.